A platform engineer at a game studio locked down Claude's shell commands so they couldn't get into a folder of signing keys. During testing he asked Claude to open one of those files, and Claude read it without running any shell command.

This is expected in Claude Code. A Bash sandboxing policy, deployed through managed settings, restricts Claude's shell commands at the operating system level. Claude's file tools and web tools work outside the policy's file, host, and credential limits, so tightening the `sandbox` keys further won't change what they can reach.

The control for those tools is permission rules. To keep Claude's file tools away from the signing keys, the engineer adds a `Read` deny rule covering that location. He should think of the two as separate layers: the sandbox policy for shell commands, and permission rules for file and web tools.